**Sandbox entry in the Claude Code VS Code command menu**

**Sandbox** appears in the command menu that you open by typing `/` in the prompt box of the Claude Code VS Code extension. The entry shows whether Claude's Bash commands run sandboxed. It also lets you switch the sandbox mode and add excluded commands. Extension v2.1.280 or later is required.